**Q: Did the single-agent-loop-kit support-desk audit find rules in the router prompt that contradict each other or are out of date?**

A: Yes, the plan from the 2026-10-09 audit flagged several in `router.md`. "always call orders before shipping" conflicts with "route to shipping first" for delivery timing. Shipping refuses without a tracking id, so the second rule cannot be followed as written, and merging orders and shipping removes both. The rule "route to returns even if they also ask about something else" invites dropping the other half of a two-part request. "warm and concise" clashes with a fixed closing line on every reply. The plan also says "Think step by step", at `router.md:4` and `returns.md:4`, was written for older models.